**How to publish a Linked billing app when Anthropic invoices your organization**

These steps apply to Linked billing, a feature of Claude Platform OAuth (beta) in which customers link their organizations to your app so that it can bill them. They are for organizations with invoiced billing, where Anthropic invoices you for API usage and you buy no prepaid credits. You need the Admin role and an app that is set up for Linked billing.

1. **Set up client authentication.** Invoiced billing doesn't waive this requirement. It has to be in place before you publish.
2. **Finish your testing.** No review period sits between publishing and launch, so publish when you are ready for customers to link.
3. **Click Publish app.** In the Claude Console, click **Publish app** for your app. A dialog box opens.
4. **Click Publish app in the dialog box.** The button there has the same label.

The app is live as soon as that second click publishes it, because Anthropic doesn't review apps from invoiced organizations. On the OAuth apps page, a live app has the status **Active**, and any eligible customer can link to it.

Several preparations are unnecessary on this path. You don't add a DNS record to prove a domain, and you can leave the app without a homepage. The publishing rule for redirect URIs doesn't apply to your app either.

Going live changes the spend cap rules for customers. A cap becomes optional on the approval page, and a cap saved during testing stays in place until the customer raises or removes it.